**Q: I'm annotating our API inventory with data-handling notes. What goes next to `/v1/environments`? Same as the agent routes?**

Yes, the same note applies. For dynamic workflows, the beta feature of Claude Managed Agents in which an agent writes a program that runs many agents, the data-handling terms name three endpoints:

- `/v1/agents`
- `/v1/sessions`
- `/v1/environments`

Each row in your inventory can carry two entries. For HIPAA, write "not eligible", a status that applies to all Managed Agents sub-features. For zero data retention (ZDR), write "not eligible, except for self-hosted Managed Agents under Legacy ZDR". It's also worth recording that sessions are stateful resources whose transcripts persist until you delete them.